12/12 false divergences were reported by the parity referee in Run 1 of the Claude Code Migration Kit, because the referee itself had two comparator bugs that had to be fixed before its verdicts could be believed. That judge was built late, inside Step 6, as it was in each of the three test runs that Anthropic's kit documents. The lesson, combined with the method stated in the companion blog post, was the basis for reconstructing a prompt that builds the judge earlier: `prompts/00b-judge-setup.md`.